The Airmail MCP server, which connects Claude to the Airmail email client for macOS, includes five tools for accounts and settings. Two of them work on account settings: get_account_settings and update_account_settings. Another pair covers vacation settings, namely get_vacation_settings and set_vacation_settings. The fifth is enable_disable_account. These names come from the tool list on the Airmail plugin's page in the Claude marketplace.